To confirm that an Enterprise Frontier Safeguards (EFS) customer-held Amazon S3 bucket is set up properly, "Test setup" in the Claude Console and subsequent checks read the bucket's configuration and exercise a test object. The role they use, `anthropic-efs-${RoleDigest}-verify` (RoleDigest being the stack's own 20 characters), may call `s3:PutObject`, `s3:GetObject`, `s3:GetObjectVersion`, `s3:DeleteObject` and `s3:DeleteObjectVersion` for that object. That set of five is confined to `verify/*` and `safeguards-data/verify/*` by the CloudFormation statement `ProbeUnderVerifyPrefix`.